`CLAUDE_RUNNER_META_<LABEL>`, `CLAUDE_RUNNER_CLIENT_PLATFORM` and `CLAUDE_RUNNER_SPAWN_REASON` can all be unset in the `spawn-runner` hook of a Claude Code self-hosted environment (public beta on Team and Enterprise plans), so read them with a default. The first is the session's value for a label named with `--hook-label`. The second is the surface that created the session, such as `web_claude_ai`, `desktop_app`, `ios` or `scheduled_trigger`. The third says why Anthropic sent the request, such as `runner_lost` or `resumed`, and requires Claude Code v2.1.318 or later on the orchestrator.

```bash
size="${CLAUDE_RUNNER_META_SIZE:-}"
reason="${CLAUDE_RUNNER_SPAWN_REASON:-}"
```